**Consolidating cloud projects while drafts are still open**

A regional newspaper is moving its archive-digest generator from an old Google Cloud project to a new one on Friday night. Several long digests from `claude-opus-4-8` are paused partway, and the developer plans to copy their saved continuation data across and finish them after the move.

Those saved values are resumption tokens from Resumable Messages (beta, header `resumption-2026-10-08`), and they are scoped. Ordinarily only the organization and workspace that received a token can use it. On Claude Models on Google Cloud (Google managed), the Google Cloud project stands in for both, so the new project can't use tokens issued to the old one.

The developer should finish the paused turns from the original project before shutting it down. Timing matters too, since a resumption token expires 24 hours after the response that returned it.